**Q: Is the URL passed to my `navigate` method already normalized? Can I hand it straight to the browser?**

It is not normalized. In the beta browser toolset of the Anthropic TypeScript SDK (`browser_toolset_20260801`), a driver's `navigate` member gets `input.url` exactly as the model wrote it. The value can also be one of the words `back`, `forward` or `reload` rather than an address.

Interpret the address the same way your `urlPolicy` (your check on each `navigate` address) interprets it. If the scheme is missing, as in `example.com`, prepend `https://`. Refuse every other scheme that you don't intend to open; `javascript:`, `view-source:`, `data:` and `file:` are examples.